# Choosing an RBAC Groups Endpoint in the Claude API

The beta organization endpoints under `/v1/organizations/rbac_groups` in the Claude API handle RBAC Groups in a Claude Enterprise tenant. They create, list, retrieve, update and delete groups, and they also list, add and remove group members. The questions below point to the right call for working with existing groups.

**Do you need every group or just one?** Use `GET /v1/organizations/rbac_groups` for a list of the tenant's RBAC Groups. When the ID is already known, `GET /v1/organizations/rbac_groups/{rbac_group_id}` fetches that group alone.

**Do you want to rename a group?** Send `POST /v1/organizations/rbac_groups/{rbac_group_id}`, which updates the group's name. The update uses the `POST` method. This call is not an option for a group with source type `"scim"`, meaning one provisioned by an identity provider, because such groups cannot be modified via the API.

**Do you want the group gone?** Call `DELETE /v1/organizations/rbac_groups/{rbac_group_id}`. For a `"scim"` group, deletion through the API is not possible while a directory is connected.

**Did you get a 404 with `rbac_group_not_found`?** That error code comes with HTTP status 404 and means the RBAC Group is not among the organization's groups. Its `details` value is an object of type `BetaRBACGroupNotFoundErrorDetails`, which contains `error_code: "rbac_group_not_found"`. The list endpoint, `GET /v1/organizations/rbac_groups`, shows which RBAC Groups the Claude Enterprise tenant has.